A developer who wants a coding agent to operate a live Chrome browser, and to look inside it, can find a plugin for that job in the Claude marketplace. The job has two halves: control, such as clicking and navigating pages, and inspection, such as reading console messages and network requests. The plugin that offers both directly from the coding agent is Chrome DevTools, whose marketplace page is claude.com/marketplace/plugins/chrome-devtools-mcp.